# Code walkthrough: waiting on a plugin scan in Python

A pipeline that releases Claude Enterprise plugins through the Plugins API uploads a build to a pinned plugin (one whose uploads are stored without being served), waits for the content scan, and chooses whether to promote. In this Python sketch, `get` is your own helper that sends an authenticated GET with an Enterprise Admin API key and returns parsed JSON.

```python
import time

def may_promote(get, plugin_id, version, limit=15 * 60):
    path = f"/v1/organizations/plugins/{plugin_id}/versions/{version}"
    deadline = time.monotonic() + limit
    while True:
        scan = get(path)["content_scan"]
        if scan is None:
            return True
        if scan["status"] != "processing":
            return (scan["status"] == "completed"
                    and scan["assessment"] in ("pass", "warn"))
        if time.monotonic() >= deadline:
            return False
        time.sleep(30)
```

**Before the call.** Record the plugin's `latest_version_id`, then upload with `POST /v1/organizations/plugins/{plugin_id}/versions`.

**`scan is None`.** No scan exists for this version, so nothing needs waiting for and promotion is permitted.

**`time.sleep(30)` and `limit`.** Re-read the version at 30-second intervals. Most scans are done in about 1–2 minutes, but the API sets no time limit, so the 15-minute cutoff is the pipeline's own.

**`("pass", "warn")`.** Both permit promotion. A `warn` has two possible meanings: a real warning, or a failed scan that an organization owner, or a member whose custom role can manage **Libraries**, allowed in claude.ai. The second kind can carry the failed scan's `reason`, and no field separates the two.

**A `False` result.** Keep the version's ID and do not promote it in this run. The run continues: it still sets `served_version_id`, sending the ID of the version you want served, taken from your own records.